**Q: Which status values can an MCP task have in Claude Code? I'd like to send `queued`.**

`queued` won't work. The `status` field is required and must be one of five values: `working`, `input_required`, `completed`, `failed`, or `cancelled`. While a task reports `working`, Claude Code keeps polling it with `tasks/get`, so use that for a job still waiting or running, and describe the details in the optional `statusMessage`.

What happens with an unrecognized value depends on where you send it. In your MCP server's initial task answer to `tools/call`, it makes the call fail with the `Unsupported result type` error. In a later `tasks/get` response, Claude Code asks your server to cancel the task and reports it to Claude as failed.